Code execution and file creation has a set of approved domains that Claude's sandbox can access when network access is enabled:

- Anthropic services: api.anthropic.com, statsig.anthropic.com
- GitHub: github.com
- NPM: registry.npmjs.org, npmjs.com, npmjs.org
- Python: pypi.org, files.pythonhosted.org, pythonhosted.org
- Rust: crates.io, index.crates.io, static.crates.io
- Ubuntu: archive.ubuntu.com, security.ubuntu.com
- Yarn: yarnpkg.com, registry.yarnpkg.com

Team and Enterprise owners can whitelist additional domains in Organization settings > Capabilities.